**Aiera plugin: tool count and coverage**

The Aiera plugin in the Claude marketplace lists 18 tools for working with Aiera's financial data APIs. They fall into eight subject areas: indexes, sectors, events, equities, filings, watchlists, company documents and Third Bridge events. Every tool name begins with either `find_` or `get_`, as in `find_equities` and `get_filing`. Company documents have the largest group, with four tools, while sectors have a single one.